**Adding a domain to a running session is refused**

A session update in Claude Managed Agents (beta) can return a 400 error when it gives web search or web fetch a new domain. The same error can block a new session. Both occur in a `limited` environment when an enabled web tool is allowed a domain that the environment does not open. Sessions launched by a deployment's schedule or manual run get no such error; they start, and the tool yields nothing from the unlisted hosts. The cause in all these cases is an `allowed_domains` entry that `allowed_hosts` does not cover.